**Q: I assumed the earnings notes and the customer and competitor notes in the S&P Global tear-sheet skill would go to the same set of audiences. Do they?**

Not quite. Each file serves three of the skill's four audiences, but a different three. `/tmp/tear-sheet/earnings.txt` is structured text holding the quarter, date, key quotes, guidance and key drivers, and it is used for Equity Research, IB/M&A and Sales/BD tear sheets. `/tmp/tear-sheet/relationships.txt` is structured text listing customers, suppliers, partners and competitors, each with descriptors, and it is used for IB/M&A, Corp Dev and Sales/BD. IB/M&A and Sales/BD therefore use both files, Equity Research uses only the earnings file, and Corp Dev uses only the relationships file.